OpenTelemetry auto-instrumentation patches the Python `logging` module but leaves `print` alone, so comparing `logger.info()` with `print()` is one useful test when an agent container's logs fail to reach CloudWatch. Two other checks go with it: setting `OTEL_LOGS_EXPORTER=otlp` among the runtime environment variables and trying again, and reading the `Dockerfile` to learn whether its `CMD`/`ENTRYPOINT` contains `opentelemetry-instrument`. All three steps are suggested in LEARNINGS.md of anthropics/riv2025-long-horizon-coding-agent-demo, an archived demo that builds applications from GitHub issues on AWS Bedrock AgentCore.